After a long talk with Claude about reorganizing his bakery's week, the owner has a dozen new jobs in mind: reorder flour, plan the holiday menu, sort out the delivery van. He tracks his work in the Things task manager and would rather not retype everything there.

Things (AppleScript), an extension for Claude Desktop, is meant for that step. According to its listing in the Claude marketplace, it lets users create, manage and organize their tasks directly from Claude conversations. Its stated features include creating to-dos, projects, areas and tags, along with managing the task workflow.

With the extension added, the baker can stay in the conversation and ask for the flour order as a to-do and the holiday menu as a project. The extension connects Claude Desktop to Things through AppleScript automation.